`isError: true` marks an MCP tool result as an error. When a foreground MCP call in Claude Code returns such a result, Claude receives its text as the tool's error message. Long error text gets shortened: beyond about 11,000 characters, only the first 5,000 and the last 5,000 characters are kept, and a marker between them states how many characters were removed.